Mei's company uses Claude Platform on AWS. A friend sent her a command for listing environments that targets `api.anthropic.com` with a bearer API key, but what Mei has are AWS credentials and a workspace ID.

On Claude Platform on AWS, the beta List Environments method (`GET /v1/environments`) uses a regional host and a request signed through curl's `--aws-sigv4` option:

```bash
curl https://aws-external-anthropic.$AWS_REGION.api.aws/v1/environments \
    -H 'anthropic-version: 2026-10-21' \
    -H 'anthropic-beta: managed-agents-2026-04-01' \
    --aws-sigv4 "aws:amz:$AWS_REGION:aws-external-anthropic" \
    --user "$AWS_ACCESS_KEY_ID:$AWS_SECRET_ACCESS_KEY" \
    -H "x-amz-security-token: $AWS_SESSION_TOKEN" \
    -H "anthropic-workspace-id: $ANTHROPIC_AWS_WORKSPACE_ID"
```

The region appears twice, in the URL and in the signing string. The access key ID and secret go in `--user`, the session token in `x-amz-security-token`, and the workspace in `anthropic-workspace-id`. The version and beta headers match those of the direct Claude API call.